# Design Note: Automating Claude Code Around a Repository

Our team has three automation needs, and each maps to a different Claude Code mechanism.

## Reacting to repository events

Work that should begin when someone opens a pull request goes to GitHub Actions, where Claude Code runs in our CI pipeline. We use the same option for the weekly dependency audit, because GitHub Actions is the best fit for cron schedules that should sit next to the workflow config.

## Calling Claude from a script

For CI steps, pre-commit hooks and batch processing, Claude Code runs non-interactively with `claude -p`. Another command's output can be piped in, with the instruction passed as an argument:

```bash
git log --oneline -20 | claude -p "summarize these recent commits"
```

Here the last 20 commits become the input, and Claude is asked to summarize them.

## Watching something during a work session

A developer who wants to check on something repeatedly while working uses `/loop`. It runs inside the current CLI session and is intended for quick polling for as long as that session is open. We don't use it for the weekly audit, which isn't connected to anyone's open session.

## Rule for scheduled prompts

Because a scheduled task runs autonomously, it cannot stop to ask what we meant. Every scheduled prompt must therefore say what counts as success and what happens to the results. Our model prompt is: "Review open PRs labeled `needs-review`, leave inline comments on any issues, and post a summary in the `#eng-reviews` Slack channel." The dependency audit prompt follows that shape, naming what to check and where to report.